**"Build more" compared with "communicate better" in Twilio's Feature Factory**

Twilio's Michael Carpenter built the Feature Factory, an idea-to-code subagent pipeline, with Claude Code. Analyzing his sessions, he found a handful of friction events in which the agent made the wrong choice: misdiagnosing a failure, skipping a validation phase, using the wrong tools.

| Problem | First instinct | Fix that he reported |
|---|---|---|
| Friction events in sessions | A queue runner, retry logic, or orchestration to force the right sequence | A 40-line markdown file |
| Headless (no human in the loop) sessions wasting money on infrastructure validation | Not stated | A different prompt |
| Chaos validation needing scope gating | Not stated | One sentence in the architect prompt |

The 40-line file did three things. It named the specific tools to use, it said "do not skip live call phases," and it specified per-phase retry budgets. Carpenter's conclusion is that when the AI isn't doing what you want, the answer is almost always "communicate better," not "build more." He regards CLAUDE.md, the project instruction file, as the most powerful tool because it loads into context every session, so each instruction there applies everywhere, automatically.

Carpenter did choose to build in another area. He wrote local memory and dreaming systems himself, for two reasons: the patterns are really just API calls, and integrating anything deeply into a workflow means understanding the abstraction first. In place of the standard "build versus buy" framing, he describes building core pieces or an MVP (minimum viable product) and then integrating. He added that the problem changed with scale, since single-developer memory is a file-system problem while multi-tenant agent memory with audit trails is an infrastructure problem.